**Q: Which product names can show up in the Claude Enterprise cost report? I'm seeing `cc_security_autopatch` and "other".**

The `product` field of `GET /v1/organizations/analytics/cost_report` names the surface that produced the cost. Its values include `chat`, `claude_code`, `cowork`, `office_agent`, `claude_in_chrome`, `claude_design`, `claude-tag`, `chat_cowork_unified`, `claude_meetings` and `science`. `claude-tag`, spelled with a hyphen, is Claude Tag, the Claude product in Slack. `cc_security_autopatch` is work that Claude Security runs for the organization, and some unattributed usage is reported as "other".

The field is null unless product is in `group_by[]`, and it can also be null on grouped rows whose usage cannot be attributed to a known surface. The endpoint is legacy, for Claude Enterprise plans with the `read:analytics` scope; new integrations should use `GET /v1/organizations/analytics/cost`.